A pipeline extracts file paths from the tool calls in employees' Cowork conversations. It crashes with JSON parse errors, always on calls with very long arguments, so the developer starts writing code to patch up missing braces.

Those strings were cut deliberately. The Claude Compliance API's local session messages endpoint (Claude Enterprise, sessions on users' machines) limits tool strings through `tool_use_input_max_bytes` and `tool_result_max_bytes`, 10,000 bytes each by default. A string over its cap is cut on a character boundary and gets an in-band suffix, for example `…[truncated; pass tool_result_max_bytes=-1 for the server max]`. Its block carries `"truncated": true`.

A `tool_use` block's `input` is a JSON-encoded string, so a truncated one is no longer valid JSON. Check `truncated` first and parse only untruncated inputs. For the rest, raise the cap and refetch; `tool_use_input_max_bytes=-1` returns up to about 1 MiB.